**`session.status_terminated` and `session.deleted` in the Managed Agents tool loop (Python)**

`session.status_terminated` and `session.deleted` share one branch in the Claude Managed Agents reference loop:

```python
case "session.status_terminated" | "session.deleted":
    calls.clear()
```

`calls` is the table of pending tool calls. With it empty, the next task update finds that no task is wanted, so open approval prompts and running tool tasks are cancelled. The table is also emptied when a turn ends, meaning a `session.status_idle` with a stop reason other than `requires_action`. The loop works against the beta sessions API on Python 3.11+ with `anthropic` 2.19.0+.